# Review Notes: Draft Onboarding Memo for a Claude Enterprise Plan

A colleague drafted a memo for new members of an organization's Enterprise plan, which is a Claude for Work plan. Four sentences need correcting. The corrections hold equally for the Team plan, the other Claude for Work plan.

**Draft:** "Nobody at the company can obtain your chats with Claude."

**Comment:** This is wrong. The Primary Owner, whom the organization designates to manage Work accounts, can request access to a member's user data through data exports. An export may contain conversations with Claude, uploaded files and usage patterns. Name all three in the memo.

**Draft:** "Once your account exists, only you can end your access."

**Comment:** Remove this. If necessary, the Primary Owner can take away a member's access to the Claude for Work plan account.

**Draft:** "Please read Anthropic's Consumer Terms of Service, which cover your work use."

**Comment:** Where Anthropic acts as the data processor, neither the Consumer Terms of Service nor the Privacy Policy applies to use of the Claude for Work plan. The memo shouldn't present the consumer terms as covering that use.

**Draft:** "Anthropic's Privacy Policy has nothing to do with our organization."

**Comment:** This goes too far in the other direction. The Privacy Policy does describe how Anthropic collects, uses and shares personal information when it acts as a data controller in providing Claude services to an organization. The exclusion concerns Claude for Work use where Anthropic is the data processor. State both roles so that members see the distinction.